**Product spec excerpt: customer-paid summaries in a meeting-notes app**

*Goal.* Larger customers pay for their own Claude usage instead of drawing on our account. The app generates summaries with Claude Opus 4.6 through the Claude API.

*Mechanism.* We use Linked billing, which Anthropic launched in beta on November 17, 2026. Requests carry the beta header `user-profiles-billing-2026-10-01`. After a customer links its Claude organization, the backend sets `billing_policy` to choose the payer. The choice is made request by request, on each call to `/v1/messages` or `/v1/chat/completions`.

*Eligibility.* The feature worked for customers whose organization pays Anthropic directly for API usage. The signup screen states this condition before it offers the option.

*Customer controls.* Two settings live in the Claude Console and belong to the customer: a spend cap for our app, and the ability to unlink our app. Our help text points customers there, and our design does not assume that a link is permanent or uncapped.

*Watermark wording.* The November 16, 2026 release notes reported that Claude Opus 4.6 output carried Anthropic's text watermark on supported platforms, as did output from Claude Opus 4.5, Claude Sonnet 4.5, and Claude Haiku 4.5. Our "creative recap" mode changes `temperature` from its default, and text from such a request might lack the watermark. A non-default `top_p` or `top_k` has the same caveat. Product copy therefore makes no promise that creative recaps are watermarked.

*Open item.* Decide whether the creative mode should drop its custom `temperature` or keep it with the caveat above.